Approved account scopes, minimal fields and synthetic fixtures (artificial test data) are the working conditions for one of the 12 skills in the Claude marketplace plugin Brevo Skills – Automations.app. Under those conditions, the skill can review webhook data handling or draw up a plan for Brevo reporting access. Its identifier is brevo-api-and-webhook-planning.